**My manager wants the reasoning behind round 3; my reviewer wants the exact edit. Where are they?**

*We ran `/claude-api hillclimb` on a Claude-powered support tool last week.*

Both are in that round's directory, `v3/`, under the loop's working folder (by default `.claude/hillclimb/<flow>/`):

```
v3/
  change.md
  change.patch
```

Send your manager `change.md`. It comes from the analyzer, the step that reads the train transcripts and proposes a change, and it explains what changed that round and why. Send the reviewer `change.patch`, the actual diff applied to the codebase.

Every round gets the same two files in its own `vN/` directory, beside that round's `results.jsonl`, `summary.json` and `traces/`, so the edit and its measured effect sit together.